**`reply_mode` is `null` on a channel I just looked up. Which parent level should I check to find the real value?**

None of them. In the Claude Tag API (beta, Claude Enterprise only), `reply_mode` is the one setting of the six that isn't inherited. Only the channel's own value applies, and neither its workspace nor the organization's Slack defaults supply one. A `null` means that the channel stores no reply mode.

The setting controls how Claude takes part in the channel, and claude.ai labels it **How Claude participates**. It takes a reply mode object. If several channels need a particular mode, set it on each of them. Clearing it also follows its own rules, which differ from the usual handling of `null`.